`BetaManagedAgentsWebSearchToolConfigParams::new().enabled(false)` disables web search in a Claude Managed Agents (beta) agent toolset written in Rust. Web fetch has a config of its own, `BetaManagedAgentsWebFetchToolConfigParams`, so turning off both tools takes two entries. An agent should have them turned on only when its job needs the web.

```rust
let no_search = BetaManagedAgentsWebSearchToolConfigParams::new().enabled(false);
let no_fetch = BetaManagedAgentsWebFetchToolConfigParams::new().enabled(false);
let toolset = BetaManagedAgentsAgentToolset20260401Params::new()
    .add_config(no_search)
    .add_config(no_fetch);
```